**Measuring how fast a breach becomes a written finding**

To tell early whether autonomous monitoring with Claude is paying off, a team can time one interval. The clock starts when a metric leaves its control band, the range around its normal level, and the detection script's log holds that timestamp along with the incident's tier. It stops when the agent's intent.md reaches the triage queue. The baseline for comparison is how long it used to take to get from incident to post-mortem action. The AI-native SDLC playbook uses this as the leading indicator for Stage 6 (Maintain).